# Questions and answers: why was my IP allowlist change refused?

These answers cover the Claude API endpoint `POST /v1/organizations/ip_allowlist`, which replaces an organization's accepted address ranges. The IP Allowlist API is in beta for Claude Enterprise and Claude Console organizations and isn't offered to those managed through a cloud provider.

**Where is the reason given?** Look at `error.details.error_code` in the response body. General HTTP errors are also possible.

**Why can't I clear the list?** An enforced list may not be empty, so the call returns 400 `ip_allowlist_cannot_remove_last_range`. Either add a range or turn enforcement off beforehand.

**What does `ip_allowlist_would_lock_out` mean?** This 400 says the list is enforced and your new version omits the address you are calling from. Passing the check protects only that address. Your other systems can still be shut out by an accepted replace.

**Why do I get `403` from a different network?** As long as the list is enforced and contains a range, requests from addresses outside it receive `403`.

**Is every `403` about my address?** No. The code `ip_allowlist_changes_disabled` means that Anthropic sets the organization's allowlist, and Anthropic support alone can alter it.

**Why was a large edit rejected?** One request may add and remove 450 ranges combined. Adding 250 and removing 250 comes to 500, which returns 400 `ip_allowlist_too_many_changes`. Split such a change across several requests.

**What should I do about `ip_allowlist_busy`?** Send the request again. This `409` reports that other changes to the organization were in progress and that nothing was saved.